Read-only access to a project's basic details and IAM policy is what Anthropic gets when a Google Cloud project is linked in the Verification Portal. A project owner grants it by running the setup that the portal displays. Before that setup appears, you have to name the project in the link form. Of the project's two identifiers, skip the project number and type the project ID.